Two requests land on the desk of an Owner at an architecture firm on a Claude Enterprise plan. One is an internal room-booking tool that runs on a single service account. The other is a time-tracking service where each architect has a personal login. Both offer remote MCP (Model Context Protocol) servers.

For the booking tool, request headers on a Claude custom connector fit. A request header holds a fixed credential that Claude sends on every request, which suits services that take one credential, such as an internal tool or a service account. On a Team or Enterprise plan, everyone in the organization uses that credential.

The time tracker calls for OAuth instead, because each person needs to sign in with their own account. In the **Add custom connector** dialog, that choice is **OAuth** or **Sign in now**.